An energy utility's engineer has a `values.yaml` from the Helm install of an MCP tunnel that linked Claude Enterprise to a maintenance-scheduling MCP server. That tunnel was compromised and archived. The engineer would like to keep the file for its replacement, but it still identifies the old tunnel.

Helm values can be reused, provided the old tunnel's banner didn't say "This is a beta tunnel." Three values need updating:

* `tunnel.id`: the new tunnel's ID
* `tunnel.domain`: the new tunnel's domain
* `tunnel.connectTokenSecret`: the Secret for the new connect token

The edits are made after the Owner creates the new tunnel and before you install. The replacement then goes through the Helm setup with new tokens and a new certificate authority (CA).